An Admin API key can read the Compliance API Activity Feed, including Access Transparency events (records of Anthropic personnel viewing covered content), only if it was created after the Compliance API was turned on. A key created earlier can't read the feed. The working sequence is therefore:

1. Turn on the Compliance API.
2. Create the Admin API key.
3. Read the Activity Feed with it.

The feed also accepts one other credential, a Compliance Access Key.